**Worked Example: A GPL v3.0 Violation and Its Cure**

The GNU General Public License v3.0 is the license under which the anthropics/skills repository's THIRD_PARTY_NOTICES.md lists FFmpeg 7.0.2. This hypothetical case follows one distributor of a work covered by that license.

**Step 1: the violation.** The distributor conveys copies of the work and charges each recipient a royalty for exercising the rights the License grants. Section 10 forbids further restrictions on those rights and names a license fee, royalty or other charge as an example. Its other example is initiating litigation, including a cross-claim or counterclaim, alleging that making, using, selling, offering for sale or importing the Program or any portion of it infringes a patent claim.

**Step 2: the recipients.** Under section 10, each of them automatically received a license from the original licensors to run, modify and propagate the work, subject to the License. Section 8 adds that termination of the distributor's rights leaves intact the licenses of those who received copies or rights from it. The distributor, for its part, was never responsible for enforcing third parties' compliance.

**Step 3: the notice.** A copyright holder tells the distributor of the violation by reasonable means. The distributor has never before received a notice of violation of this License from that holder, for any work.

**Step 4: the cure.** The distributor cures the violation 20 days after receiving the notice. Because it was a first notice and the cure came prior to 30 days after receipt, section 8 reinstates the license from that particular holder permanently.

**A different ending.** If the distributor's rights were terminated and not permanently reinstated, it would not qualify for new licenses to the same material under section 10.